**Q: I do a lot of front-end work and I spotted something called "MDN" in the Claude marketplace. Is that the official one, or did somebody just borrow the name? And what would I get from it?**

Its listing in the Claude marketplace describes it as the "Official MDN Claude Connector," so going by that description it is the official one. The listing says the connector provides up-to-date search and retrieval of two bodies of material: MDN's web platform documentation and MDN's Browser Compatibility Data. The short tagline on the page puts it as "Search & retrieval of MDN docs & browser compat data." The page also has an "Add to Claude" link for adding the connector to Claude.